`prompts/BUILD_PLAN_TEMPLATE.md` is a file in the GitHub repository anthropics/riv2025-long-horizon-coding-agent-demo. Claude reads it when helping a user create a new project's `BUILD_PLAN.md`, the specification that describes the application to be built. Every part of the template carries guidance on what to fill in, along with notes on compatibility with the repository's CI/CD (continuous integration and deployment) pipeline. The repository was built for the AWS re:Invent 2025 demo, is archived, and is no longer maintained.